**Testing one file of the Claude Code base action**

When only one test file matters during work on the Claude Code base action (the `base-action` folder of the anthropics/claude-code-action repository, which runs Claude Code in GitHub workflows), the file's path goes after Bun's test command. To exercise just `test/prepare-prompt.test.ts`, for instance, a developer runs:

```bash
bun test test/prepare-prompt.test.ts
```

The general command for running the project's tests is the shorter `bun test`, with no path attached.